Some worktrees outlast Claude Code's automatic sweep of old subagent and background-session working directories, and those need cleanup by hand. Two obstacles can come up. A lock makes git refuse the deletion, and `git worktree unlock` on the worktree clears it beforehand. Uncommitted changes or untracked files inside the directory call for the `--force` flag on the deletion itself. The git command that does the deleting, with or without that flag, is `git worktree remove`.